**Where does the MCP Inspector save its OAuth data, and can I move that file?**

The MCP Inspector keeps its non-secret OAuth state in `~/.mcp-inspector/storage/oauth.json` by default. That state covers discovery metadata, PKCE verifiers, the granted scope and public client ids. Entries are keyed by canonicalized server URL, and the file is written owner-only.

You can relocate it. The Inspector checks these in order and uses the first that applies:

1. `MCP_INSPECTOR_OAUTH_STATE_PATH`
2. `<MCP_STORAGE_DIR>/oauth.json`
3. `~/.mcp-inspector/storage/oauth.json`

The web client, the CLI and the TUI (terminal interface) all resolve the path the same way. Moving the file does not move your tokens, because access and refresh tokens are not stored in it; they go to the Inspector's secret store.